Some exposure is a matter of reachability: sensitive code that can be reached before login or with no user action, option combinations that quietly disable a security feature, and code that the default configuration reaches although no default feature uses it. Hunting for vulnerabilities is a separate job, and you still need a scan for that. Finding these three patterns is the work of `/claude-security:attack-surface-analysis`, a Claude Security plugin command in Claude Code.